Peter Szalontay, Co-Founder & CEO at Lazy AI, described the company's goal in Anthropic's case study: "We wanted to create a global community where building software is fun and accessible." He added that whether users want to experiment, create for fun, learn, or use these skills for business as the company itself does, "Lazy AI is the perfect playground." Lazy AI uses Claude to let users build web apps through conversational prompts.